Two long strings arrived in Aiyana's support ticket with no labels: `user_01WxYzAbCdEfGhJkMnPqRsTu` and `wrkspc_01AbCdEfGhJkLmNpQrStUvWx`. She is a help-desk technician who has been asked to look up this person's Workspace membership, and she must work out which string goes where in the URL.

The lookup uses the Claude API's Get Workspace Member endpoint, found in the beta organization section of the reference. Its example response offers a guide: the user ID there begins with `user_`, and the Workspace ID begins with `wrkspc_`. Going by those example prefixes, Aiyana puts the `wrkspc_` value in the `workspace_id` position and the `user_` value in the `user_id` position of `GET /v1/organizations/workspaces/{workspace_id}/members/{user_id}`:

```
GET /v1/organizations/workspaces/wrkspc_01AbCdEfGhJkLmNpQrStUvWx/members/user_01WxYzAbCdEfGhJkMnPqRsTu
```